# Decision guide: `Tag: 9n156` on Outlook for Mac with the Claude Office add-in

A dialog showing `Tag: 9n156` in Outlook for Mac means that the host's auth broker was unable to complete sign-in for the Claude Office add-in. The Entra app guide in Anthropic's `claude-for-msft-365-install` plugin, which covers registering an Entra (Azure AD) app in your own tenant, suggests the following order of questions.

**1. Is the account in a sovereign cloud while the app is in the commercial cloud?**

According to the guide, this mismatch is almost always the cause. Sovereign clouds are Microsoft's national clouds, such as GCC High and DoD. If the answer is yes, register the app in `portal.azure.us` and set `graph_cloud` in the add-in manifest. For GCC High, the setting is:

```
graph_cloud=us-gov-high
```

The DoD value is `us-gov-dod`.

**2. Is the app already registered in the right cloud?**

If so, turn to Conditional Access. Look for the *Require approved client app* grant, which is deprecated. That grant blocks nested app authentication (NAA), whose broker is used by desktop Office and Outlook on the web.

**3. Do you need to trace the specific failure?**

Take the Correlation Id from the error dialog and look it up in your organization's Entra sign-in logs. It is resolvable there and not in Anthropic's logs.